Figures 1-4 of the S&P Global earnings-preview-beta report template (anthropics/financial-services) are all credited to S&P Capital IQ. Figure 1 charts Quarterly Revenue & Diluted EPS. Figure 2 charts Margin Trends, covering gross and operating margins in percent. Figure 3 charts Revenue Growth y/y (%). Figure 4, Business Segment Revenue, is a table rather than a chart, and for each segment it shows latest-quarter revenue in $M, % of total and y/y change.